**Running Managed Agents on a self-hosted sandbox. Why don't my `.claude/skills` from GitHub load?**

Repository skills work in cloud sandboxes only. Claude Managed Agents discovers them by scanning the root `.claude/skills` directory of a repository mounted through the `github_repository` resource. Self-hosted sandboxes, where your own worker supplies and runs the file and bash tools, don't support that resource. With no supported mount there is nothing to scan, so rearranging the skill folders won't help.

To have skills loaded from a GitHub repository, run the session in a `cloud` environment rather than a `self_hosted` one, and mount the repository there with each skill at `.claude/skills/<skill-name>/`.